**What Claude Desktop on 3P tells Claude about where a user is**

To handle dates and times correctly for each person, Claude needs a time zone, and Claude Desktop on third-party platforms (3P) supplies it. The user's city and region are never passed along by the app. In version 20.10192.0 or later the time zone can be withheld too, but the city and region remain unshared in either position of the control involved, which is the **Location metadata** switch under **Settings > Privacy**.